One yes with a condition and one plain no: that is the data handling picture for letting the Claude Messages API condense older context at a token trigger. The no concerns HIPAA, for which the feature has no eligibility. The yes concerns zero data retention, or ZDR, and its condition is that Covered Models are subject to restrictions. Both answers describe threshold compaction, which is in beta.